**`api.wif.tunnelId`: the chart 1.x key to remove**

`api.wif.tunnelId` held the tunnel ID in 1.x releases of Anthropic's Helm chart for Claude Platform MCP tunnels (research preview). Chart 2.0.0 moved the ID to `tunnel.id`. Before upgrading, transfer the `tnl_...` value to `tunnel.id` and delete the old key. In the Claude Console, also change the federation rule's scope from `org:manage_tunnels` to `workspace:manage_tunnels`. An unset `tunnel.id` is safe, since the chart's setup component reuses the ID already stored in the `mcp-tunnel` Secret, though the explicit move keeps `values.yaml` accurate.

```yaml
tunnel:
  id: tnl_...
```